**An instruction from the morning stopped working by evening**

Yelena began a day-long code migration with Claude Code by typing "don't push". The limit held for hours. Late in the session a push went through, although she had never withdrawn the instruction.

She was in auto mode, the permission mode in which a classifier model reviews actions instead of the user. A limit stated in conversation is called a boundary, and boundaries are not stored as rules. The classifier re-reads them from the transcript on each check. If context compaction removes the message that stated the boundary, the boundary can be lost.

For a limit that must survive a long session, Yelena adds a deny rule instead. A `permissions.deny` rule can block push commands as written in every permission mode, and it does not depend on her morning message remaining in the transcript.